**Q: Just starting with Agent Skills. I load one through `container` in a Messages request. Which beta flag do I add?**

None for Skills. Agent Skills and the Skills API (the `/v1/skills` endpoints) came out of beta on the Claude API on August 19, 2026. The header they had used, `skills-2025-10-02`, stopped being required from that date. That applied to Skills API calls and also to your case: Messages API requests that load Skills via the `container` parameter.

You may still see the header in older sample code or in a codebase you inherit. Requests that kept sending `skills-2025-10-02` continued to work unchanged, so such code didn't break when the beta ended.